# Before and After: Three Tidy Habits That Discard Reasoning

Keeping a request current and free of stale entries seems like good hygiene. On Claude API models with preserved thinking, including Claude Haiku 5.5 and Claude Mythos 5.2, it has a cost: a `thinking` block is checked against the tools and messages that came before it, and an edit loses the later reasoning (`drop_block`) or fails the request (`error`).

**Refreshing a tool description**

*Before:* A file tool's description lists the directory's current contents and ends with the client's version string, rebuilt on each turn.

*After:* The description and schema text are fixed for the whole conversation. Live listings, version strings, dates and refreshed tokens are kept out of descriptions, because each changing value re-renders the entry.

**Pruning a dead tool**

*Before:* A ticketing server disconnects and the harness deletes its tool from `tools`.

*After:* The definition stays in the array. An appended `role: "system"` message carries a `tool_removal` block, which needs the beta `mid-conversation-tool-changes-2026-07-01` and must follow a user message. If a call to the tool still arrives, the harness returns an ordinary "not available" error.

**Correcting an old fact in place**

*Before:* The first user turn announced the working directory as `/repo`. After a move, the harness overwrites that line with the new path.

*After:* The original line is replayed exactly as sent. A newly appended message states just what changed: "Primary working directory: /repo/worktrees/x (was /repo)". Any other announced session fact, such as a feature flag or the environment, is updated with the same kind of delta message.